# Choosing a way to show information in Claude Desktop on 3P

Claude Desktop on 3P (the desktop app in third-party mode) has several managed-configuration keys that control what people see in the window. The right key depends on whether the content is read once, stays on screen or is computed on the device.

**A message that people read and close.** Use the object key `organizationAnnouncement` ("Organization announcement", since 5.1231.0). It is off unless set. Everyone sees one message, signed "From" and your `deploymentDisplayName`, or "From your organization", and each person can close it. Its `placement` attribute decides how prominent it is. The default, `inline`, is a card on the start screens of Claude and Code, while `modal` is a dialog over the whole window.

**A line that stays on screen.** Use the object key `banner` ("Organization banner", since 1.7196.0), a persistent strip across the top of the app window after sign-in. Set `enabled` to true, because the other fields are ignored when it is false or unset. The `text` is a single line of at most 200 characters, truncated on overflow, and an optional HTTPS `linkUrl` makes it a link. `backgroundColor` (default #F5F5F5) and `textColor` (default #000000) take six-digit hex values (#RRGGBB), applied exactly as configured and not adapted to the theme.

**Text that a program produces.** Use the object key `sessionStatusLine` ("Status line", since 4.4212.0, off unless set). Claude runs your program on the user's device, as the signed-in user, and shows the first line it prints above the message box. The program runs when a session opens, a turn ends or its result arrives, the app regains focus, or the model changes.

**One warning fewer.** The boolean `disableConfigDeprecationWarnings` ("Hide configuration deprecation warnings", since 1.40609.0) hides the in-app warning that your configuration uses a deprecated field. A final reminder still shows in the 24 hours before the cut-off.